**Q: I add mid-conversation instructions as system messages. Where in my stack should I deal with Claude models that won't take them?**

In the code that picks the model, such as your router. Only select Claude models accept `role: "system"` messages; Claude Opus 4.7, for one, rejects them with a 400 error. The code that chooses the model knows which kind it is sending to, so have it build each request.

Leave the stored history alone, with the system messages still in it. When the chosen model doesn't accept them, omit them from that request only, and move whatever instructions or tool changes the model needs into that request's top-level system prompt and tools. You'll need the untouched history when the conversation returns to a model that accepts system messages.